**Three ways to control a tool in Claude Managed Agents, compared**

A C# developer building an agent on the beta Managed Agents API can turn a tool off, let its calls pause for approval, or leave it to run without approval. The three outcomes come from different settings, and mixing them up leads to wrong assumptions about who gets asked.

| Situation | C# setting | What happens |
|---|---|---|
| Web tool the job doesn't need | `Enabled = false` in the toolset's `Configs` | The tool is off |
| Toolset under the `auto` policy | `BetaManagedAgentsAutoPolicy` as `PermissionPolicy` | A call can pause for approval |
| Custom tool with no policy of its own | `PermissionPolicy` left unset on `BetaManagedAgentsCustomToolParams` | It runs with no approval step |

**Switching off.** Web access should be enabled only when the work depends on the web. An agent that formats local source files, for instance, lists both web tools as disabled in its agent toolset:

```csharp
Configs =
[
    new BetaManagedAgentsWebFetchToolConfigParams { Enabled = false },
    new BetaManagedAgentsWebSearchToolConfigParams { Enabled = false },
],
```

**Pausing.** With `DefaultConfig = new() { PermissionPolicy = new BetaManagedAgentsAutoPolicy() }` on the toolset, a tool call may wait for a decision. The application replies from the loop in which it reads the session's streamed events, sending a `BetaManagedAgentsUserToolConfirmationEventParams` whose `Result` is `"allow"` or `"deny"`. The decision can come from a person or from the application's own rule. An unattended run should deny, and no loop should allow every paused call.

**Running unasked.** Suppose the same agent has a custom tool that posts to a team chat. That tool executes without approval until it has its own `PermissionPolicy`, which is set on its `BetaManagedAgentsCustomToolParams`.